**Q: Three-Dimensional Map in the k12-lesson-differentiation science plan: what's in it?**

It has five entries in the science teacher plan of Anthropic's `k12-lesson-differentiation` skill. The SEP(s) (Science and Engineering Practices) and CCC(s) (Crosscutting Concepts) are each listed by name with a gist of at most 10 words. The DCI (Disciplinary Core Idea) gets a brief note. A conceptual prerequisite grounds the scaffolds for the Below tier, and a Forward PE grounds the extension for the Above tier; both appear as a code plus a gist of at most 10 words. A density rule also applies: the Performance Expectation (PE) appears verbatim exactly once, in the plan's header, and full standard text is never pasted again in the map.